**How to write a block in the data quality report**

The data-consolidate skill in the Claude for Manufacturing plugin classifies every failed join between plant datasets into one of eight mismatch classes. Each class that fired gets its own block in the data quality report, and the skill tells Claude to include five things in it.

1. Name the class in plain language, not by its number: "Date-window mismatch" rather than "Class 7".
2. Give the number of records affected, and the number that would join if the fix were applied.
3. Show two or three real example rows, before and after.
4. State the proposed correction, or say explicitly that the class has no automatic fix.
5. Explain in one line what it means for the plant.

Two classes carry further reporting instructions.

*Date-window mismatch*, where two data sources cover different date ranges, comes with a pair of options instead of a single correction. The user can narrow the join to the overlapping window, or wait for the next export and re-run. Whichever the user chooses, the overlapping window has to be reported explicitly, because all the totals below it are scoped to that window.

*Duplicate key*, where a key repeats on a side that should hold it once, needs two counts: the rows the key has, and the rows that collide at the tab's grain (the fields that identify one row), taken from the query. A work order with three rows, two on the same shift and one on another, has three rows and only two colliding. This class never has an automatic fix, so Claude surfaces both rows in full for the user to judge.